**Q: For my agent-sdk-workshop project I'd like an agent that checks documents against a policy. What combination does that?**

Combine `knowledge` with the `verifier` sub-agent. This pairing is the compliance review agent, one of the ideas suggested for the Freeform ("Build Your Own") breakout in Anthropic's agent-sdk-workshop, and its purpose is to check documents against policy. Note that the two parts are different kinds of component: `knowledge` is a tool category, while `verifier` is a sub-agent. Freeform pre-selects neither, so you enable both in `config.py` and write the system prompt yourself. The recommended order is incremental: get a run working with one tool category and a short prompt, then add the sub-agent and run again.